**Does using a Claude API feature that stores data allow training on it?**

A customer's express permission is required before anything Anthropic holds for a feature can go into model training. Using a Claude API feature that needs storage therefore does not, by itself, make the stored material available for training. Without that permission, it never is. The rule belongs to Anthropic's data retention commitments and applies to the retained data of Claude API features.